`jwtToken` is the token that the Zoom Meeting SDK React Native wrapper takes in its `initSDK` call. According to the Zoom plugin for Claude in Anthropic's knowledge-work-plugins repository, the value is a Meeting SDK JWT and its purpose is SDK authorization.

```
initSDK(jwtToken)
```

It is distinct from the wrapper's other token, `zoomAccessToken`, which goes to `startMeeting` and serves host start.